A WordPress contact form can report a successful submission even though no lead or notification turns up. The fault may lie in acceptance, in the notification email or in routing to the CRM, the customer relationship management system. Telling these failures apart with redacted evidence is what `wordpress-missing-leads-troubleshooter` does, as one of six skills in the Claude marketplace plugin WordPress Lead Generation & CRO - Automations.app.